The MyBills AI plugin for Claude, which checks household bills in India inside the chat, provides four tools. Its Claude marketplace listing names them as `choose_option`, `clear_chat`, `open_agent` and `send_message`. The plugin covers electricity, water, piped gas, mobile postpaid and broadband bills, and it shows the amount, the due date and the name on each bill that it fetches.